**The `/deal-tracker` command**

`/deal-tracker` is a slash command in the Investment Banking plugin, which lives in Anthropic's anthropics/financial-services GitHub repository. Its description reads "Track and review live deal pipeline", and its argument hint is empty. The command tells Claude to load the `deal-tracker` skill. The file `plugins/vertical-plugins/investment-banking/commands/deal-tracker.md` reads:

```markdown
---
description: Track and review live deal pipeline
argument-hint: ""
---

Load the `deal-tracker` skill to review deal status, update milestones, and manage action items across live deals.
```